**Our linter alphabetizes schema properties. Harmless for Claude Sonnet 5.5?**

*It runs on every JSON file we commit, including the schema we send for structured outputs.*

Exclude that schema from the sort. With structured outputs, the Claude API feature that constrains a response to your JSON schema, Claude Sonnet 5.5 and other Claude 5.5 and earlier models write properties in the order the schema lists them, required and optional alike. Claude can skip an optional property and can't return to it after writing a later one. Alphabetizing could lift an optional `address` above a required `name`, and the value could then be lost even when your input contains it. Keep optional properties after the required ones:

```json
{
  "type": "object",
  "properties": {
    "name": { "type": "string" },
    "address": { "type": "string" }
  },
  "required": ["name"],
  "additionalProperties": false
}
```